Resumable Messages adds its own recovery steps to Claude Messages API streaming, but only for requests that enable it, and the feature is in beta. Two cases are covered. First, a stream that reaches `max_tokens` or the server timeout ends with a stop reason and can be resumed if `message_delta` has a resumption token, although the server timeout sometimes ends in a `timeout_error` instead. Second, a stream that fails on a request that sent a resumption token is retried by sending that request again with the same token.